Removing recordings from Zoom Contact Center can be done through four API endpoints: one for a single recording, one for an engagement's recordings, one for a queue's recordings and one for a user's recordings. According to the Zoom plugin's granular OAuth scopes reference, in Anthropic's knowledge-work-plugins GitHub repository, these four endpoints share one scope rather than each having its own:

```
contact_center:delete:recording:admin
```